SDK browser and computer toolsets, available in beta for Anthropic's Python and TypeScript SDKs, exist to automate applications that lack a programmatic interface. An agent built on them works in a web browser or on a desktop, so it can use an application without calling it through code. The browser toolset covers work on webpages, and the computer toolset covers work on a desktop, where Claude uses the mouse and keyboard.